Governed requests, in Inference hooks for Claude Enterprise, are the inference requests behind a user's conversation or session. What Anthropic sends to the organization's AI security server for them never includes system prompts or tool definitions. Content that a user provides outside a message might not be inspected; examples are saved preferences, project instructions, project documents, and selected code.